**`allowedMcpServers` and `allowManagedMcpServersOnly`**

`allowedMcpServers` defines an approved list of connectors for Claude Code, and developers can add to that list. Setting `allowManagedMcpServersOnly` changes it from a starting point to a fixed rule, so that only the admin's list counts. Anthropic's enterprise guide to securing coding agents (November 23, 2026) flags one exception. Connectors that the desktop app delivers skip this list, and admins limit them in organization connector settings.